**Exempt paths and nits in the Anthropic Terraform provider's REVIEW.md**

REVIEW.md in anthropics/terraform-provider-anthropic treats a change as not breaking when it is confined to `docs/`, `examples/`, tests, CI, `tools/`, `scripts/`, message wording or debug logs. The `docs/` directory is rendered from the schema descriptions by `scripts/generate-docs`. For mild cases the file asks for a nit, a minor review remark, rather than silence. Its two examples are a new default that makes every resource plan one update, and `UseStateForUnknown` dropped from a computed attribute.